`tres-cost-basis` is the skill that Step 5, Cost Basis, invokes within `tres-onboarding`, the eight-step entity onboarding skill of the TRES Finance plugin for Claude Code. It walks the user through strategy selection if needed, triggers the cost basis calculation, and surfaces per-asset results along with financial issues. As needed, it also covers reevaluations, spec-ID rules and related cost basis operations.